Ad-manager, one of the skills in Anthropic's Small Business plugin, cautions against reading two weeks of ad data as a trend, since small accounts swing hard from week to week. The skill claims that half of all "the ads stopped working" panics are normal variance. It adds that reacting to them destroys the ad platform's learning and makes results worse.